**Q: I like clean installs. Before our migration to Claude Enterprise, I plan to uninstall Claude Desktop on our Windows 10 PCs and put the new version on fresh. We use the MSIX package. Any problem?**

Yes, so update Claude in place instead. With the MSIX install on Windows versions before Windows 11 (build 22000), which includes Windows 10, uninstalling or resetting Claude can delete the Claude (third-party) data. Claude (third-party) is the app as it runs on your cloud provider, and the migration brings each user's local chats, sessions, projects, and tasks from that setup on the same computer.

Do the in-place update to Claude Desktop 4.16336.0 or later before you make the configuration change to Claude Enterprise.